Some people give consent for a clinical trial and then miss one or more required criteria during screening, so they are never randomly assigned to the study intervention or entered in the study. A protocol needs to say how such cases are handled and, where it applies, under what conditions and criteria a second screening is acceptable. The NIH-FDA Phase 2/3 clinical trial protocol template, included in Anthropic's anthropics/healthcare clinical-trial-protocol skill, calls these participants screen failures and addresses them in Section 5.4.